An operations engineer at a sports-equipment maker is deploying Zoom's example chatbot that answers with Claude. She did not write the code and simply needs to know which settings to fill in on the server.

Zoom's `zoom-chatbot-claude-sample` is configured with four environment variables, which are values set outside the code and read when the app runs. The Team Chat samples reference in the Zoom plugin for Claude, held in Anthropic's `knowledge-work-plugins` repository, lists them:

```bash
ANTHROPIC_API_KEY=your_api_key_here
ZOOM_CLIENT_ID=...
ZOOM_CLIENT_SECRET=...
ZOOM_BOT_JID=...
```

One variable belongs to the Anthropic side: `ANTHROPIC_API_KEY`, for the sample's Claude API integration. The remaining three, `ZOOM_CLIENT_ID`, `ZOOM_CLIENT_SECRET` and `ZOOM_BOT_JID`, belong to the Zoom side. The engineer replaces each placeholder with the real value for her company's accounts.